Previews of an event still being produced are opt-in for Claude Managed Agents on Amazon Bedrock (beta): a stream connection gets them only by setting the `event_deltas[]` query parameter, which accepts `agent.message` and `agent.thinking`, and event history contains none of them. A preview usually ends when the complete, buffered event with the matching id arrives. Before that come any number of `event_delta` updates sharing the id, possibly none. The preview's opening signal, holding nothing but the type and id of the upcoming event, is `event_start`.